Refusals, which are requests that a Claude model declines, can reach Claude Platform code through four features that Anthropic addresses by name: batches, threads, compaction and Managed Agents. For each of the four, Anthropic documents how a refusal shows. That coverage sits in the "Refusal responses" reference, which also describes a refusal's fields and when it arrives.